**Converse, InvokeModel and resuming long Claude responses**

An application that calls Claude through Converse on Amazon Bedrock (bedrock-runtime) has no way to pause a turn and resume it with a resumption token, because InvokeModel is the only bedrock-runtime route that supports this. Where the application runs matters as well: AWS GovCloud is excluded, on bedrock-runtime and on Amazon Bedrock alike. These are the Bedrock conditions attached to the beta feature named Resumable Messages.